An accounts-payable analyst has a script that posts expense summaries into Zoom chat under her own name. Her manager asks for Approve and Reject choices on each summary so that requests can be handled with a click, and she searches for the setting that adds them.

Her script uses the Team Chat API, which sends plain text or markdown as an authenticated user, and that API can't do this. The API Selection Guide in the team-chat skill of the partner-built Zoom plugin, kept in anthropics/knowledge-work-plugins, calls "Team Chat API can send buttons" a misconception. It states that only the Chatbot API supports interactive components: buttons, forms and dropdowns.

To get clickable approvals, she sends the summaries through the Chatbot API at `POST https://api.zoom.us/v2/im/chat/messages`. They will then appear from a bot rather than from her, and the app handles the button clicks through webhooks.